**We've shipped a few React Native apps, but this is our first with the Zoom Video SDK wrapper. Is there a recommended order of operations when a component needs to do something with, say, audio or chat?**

There is a four-step pattern in the Video SDK React Native architecture guide of the Zoom plugin, the partner-built Claude plugin in Anthropic's knowledge-work-plugins repository. First, resolve the helper from context; helpers are the wrapper's modules for areas like audio or chat, exposed by `useZoom()` or the handler. Second, call the helper API. Third, handle the event callback, the part that `useSdkEventListener` and `EventType` power. Fourth, update the UI or store. Note the sequence: the UI or store update comes last, following the event callback.